Decision explainability, in Anthropic's "Zero Trust for AI Agents" guide, asks whether any agent action can be traced back to the input that triggered it and whether the agent's choice of response can be explained. For regulated industries that handle financial, health, or personal data, the guide says this explainability "is not optional." It lists three things explainability enables: compliance demonstration, incident investigation, and customer trust.